A vendor of help-desk software deploys into whichever cloud each customer prefers: some run on AWS, others on Google Cloud or with Microsoft. Today the vendor maintains a different model choice per environment and would prefer one Sonnet model everywhere.

Claude Sonnet 5.5 fits, since it is offered across all of those. It launched on September 28, 2026, with the model ID `claude-sonnet-5-5`, and is available on:

- the Claude API
- Claude in Amazon Bedrock
- Claude Platform on AWS
- Claude Models on Google Cloud (Google managed)
- Claude in Microsoft Foundry

The vendor can settle on Claude Sonnet 5.5 for AWS customers through either of the two AWS options, for Google Cloud and Microsoft customers through their respective platforms, and for its own hosted tier through the Claude API. Code written for Claude Sonnet 5 can break on Claude Sonnet 5.5, so existing requests need checking first.